Tineo, a travel-planning service with a plugin for Claude, is built around a shared itinerary. According to its Claude marketplace listing, that itinerary gathers flights, stays, transport, activities, tickets and travel documents in one place. A user builds it with friends and an AI assistant and keeps updating it while the plans for the trip take shape.